**The `offline_access` scope in Workforce Identity sign-in**

`offline_access` is the scope that Claude Desktop on 3P requests from the organization's identity provider (IdP) during in-app Workforce Identity sign-in to Google Cloud's Agent Platform (formerly Vertex AI). Its purpose is to make the IdP return a refresh token, which the app uses to renew the sign-in silently. The app asks for this scope on its own. Where an IdP rejects it, the administrator sets the `omitOfflineAccess` field of `inferenceVertexWorkforceOidc` to `true`, at the cost of silent renewal.